# Self-Check: True or False on Claude API Async Tool Results

In the Claude API, on a model that supports async tools, an application can answer a custom tool call with a running result (`status: "running"`) and send a late result when the work is done. Judge each statement before you read its answer.

**1. "The short reference that Claude mentions for an async call is the call's `id`."**
False. The API gives each async call a short reference in the text that it adds to results. It is separate from the `id`, only Claude uses it, and your application doesn't send or parse it.

**2. "Users never see that reference."**
False. It can show up in Claude's responses or thinking, so anyone who can read those can see it.

**3. "A result that quotes the reference must be real."**
False. The reference proves nothing about whether a result is real.

**4. "The text that the API adds to running and late results counts toward input tokens."**
True. In a late result, the API adds one or two tokens for each line of output. You don't write or parse that text.

**5. "Setting both `status: "failed"` and `is_error: true` is a safe way to report an error."**
False. No block may hold both fields, whatever their values. Choose one, and supply `content` that is non-empty text.

**6. "A quick lookup tool can return `status: "completed"` as its first result without the wait tool in `tools`."**
True. The first result of any tool that your application runs may carry `completed` or `failed`, and that call doesn't need the wait tool (`wait_20261101`), which exists so that Claude can wait for a result.